**New to this. What about Claude itself convinced GitLab to sign up for the Enterprise plan?**

Two qualities influenced the decision, according to Anthropic's case study on GitLab: Claude's advanced capabilities and its human-like communication style. The case study also names the expanded context window, the amount of conversation Claude can hold in view at once, as one of Claude's key advantages, since it allows more natural and context-aware conversations. Taylor McCaslin, product lead for AI and ML tech at GitLab, said of it: "It's a game-changer. I can have extensive conversations with Claude while maintaining the context of the entire chat."